# Editing Review: Correcting a Draft Description of Clio

A writer drafted this summary of Anthropic's Clio system:

> "Clio is Anthropic's tool for reading user chats. Its results can never be connected to an account, and Anthropic simply assumes that the output is private."

**Comment 1: "tool for reading user chats."** This misstates the purpose. Clio performs aggregated, privacy-preserving analysis so that Anthropic can understand important trends and behaviors without compromising individual privacy or customer confidentiality. When it runs for research or aggregate product-usage analysis, it provides Anthropic employees with no access to raw user conversations or customer-specific data.

**Comment 2: "can never be connected to an account."** The word "never" is too broad. Anthropic uses a different version of Clio to improve its safety systems, and the results of those safety-focused runs can be linked back to individual accounts. The draft should also give the limit on this: strict access controls mean that only a small number of authorized staff can view those results.

**Comment 3: "simply assumes."** Anthropic did more than assume. It conducted extensive testing, auditing and benchmarking to validate that Clio's outputs hold no identifiable private information when the system is used for research or aggregate usage analysis.

**Revised text:**

> "Clio lets Anthropic understand usage trends while preserving privacy. In research and aggregate-usage runs, employees have no access to raw conversations or customer-specific data, and Anthropic has tested, audited and benchmarked the system to validate that outputs carry no identifiable private information. A different, safety-focused version yields results that can be linked to accounts, and viewing them is limited to a small number of authorized staff."